**Our debug panel prints `block.thinking` for Claude Fable 5.2 and shows nothing, though the block exists. Is this a bug?**

No, it is the default. The `display` field inside the Claude API's `thinking` parameter decides what a `thinking` block carries. On Claude 4.7 and later models, including Claude Fable 5.2, and on Claude Mythos Preview, `display` defaults to `"omitted"`, which leaves the block's `thinking` field empty.

To fill your panel, ask for a summary. In the Python SDK, pass this to `client.messages.create`:

```python
thinking={"type": "adaptive", "display": "summarized"}
```

The field then holds a summary of Claude's thinking. If you stay with `"omitted"`, don't discard the blank blocks: a `thinking` block has to be passed back to the API even when its `thinking` field is empty.